At $100 a month when bought on the web, an individual gets the Claude Max plan. Someone who subscribes through a mobile app may see a different amount, because the price can depend on the app platform. Billing currently runs month to month, with no other term on offer for Max, and both the price and the plans themselves remain subject to change at Anthropic's discretion.